Organizing a family reunion trip has left a nurse with a dozen browser tabs open, each showing a different tour, and she keeps losing track of which one said what. She wants to weigh the choices against each other in one place during a short break between shifts. The Viator app, which appears in the Claude marketplace on claude.com and searches Viator's catalog of tours, attractions and experiences, addresses this problem. According to Viator's listing, each result focuses on practical details, so that users can compare experiences "without jumping between pages or tabs." After adding the app to Claude, she can describe her destination and the family's interests in natural language, narrow the results by dates, price range or categories, and then compare the experiences from the details given in the results themselves.